Scheduled tasks in Claude Desktop on 3P (third-party) may prompt again for MCP tool approval right after every start of the app, in the interval before the app has fetched its configuration from the bootstrap server. This happens when the approval lifetime for scheduled tasks is among the values that the bootstrap server sets. The key in question is `mcpScheduledTaskApprovalLifetimeDays`, shown as "Scheduled-task tool approval lifetime".